**Choosing SAML 2.0 or OIDC when adding Claude to Okta**

Two sign-on methods are available when an admin adds Claude as an application in Okta: "SAML 2.0," which is the recommended choice, and "OIDC." After picking one, the admin gives the app the name "Claude" and continues with "Next." The choice appears in the Okta Admin console under Applications → Applications → Create App Integration, which is where single sign-on (SSO) configuration on the Okta side begins for Claude Team plans, Enterprise plans, and Console organizations.